**The `status` field of an organization invite**

`status` reports the state of an invite in the object returned by the Claude API's Create Invite endpoint, POST `/v1/organizations/invites`. It takes one of four values: `accepted`, `deleted`, `expired` or `pending`. Anthropic's example response for this endpoint shows the last of them:

```json
"status": "pending"
```

Pending invites count toward the member limit that Anthropic sets for an organization, and a request made once that limit is reached fails with the 400 error code `org_member_limit_exceeded`.